**I'd like a few broad catch blocks in my Java service instead of one per status. What wider exception types does the Anthropic Java SDK offer for Claude API calls?**

Four classes in `com.anthropic.errors` cover that:

- `SseException` is an error event that arrives inside a stream.
- `AnthropicServiceException` spans every error response plus every stream error event.
- `AnthropicIoException` handles transport trouble: a failed connection, a client timeout, or a connection lost in mid-stream.
- `AnthropicException` catches all of the above.

```java
try {
    // Claude API call
} catch (SseException e) {
    // error event in a stream
} catch (AnthropicServiceException e) {
    // error response
} catch (AnthropicIoException e) {
    // network failure or timeout
}
```

List narrower classes before wider ones. When you inspect the error, note that `errorCode()` and `type()` both return an `Optional`.